**`max_tokens` over 21,333: a client-side rule**

`max_tokens` has no streaming requirement in the Claude API itself. The requirement lives in five SDKs: Python, TypeScript, Go (which names the field `MaxTokens`), Ruby and Rust. Each refuses a request that doesn't stream once the value goes past 21,333. Streaming the request gets around the check, and code that wants one finished message can still obtain a single complete message from the stream.